Replaying a saved conversation seemed like a quick way to reproduce a bug in an inventory-lookup agent. The developer copied every client-side event from the old run, including a custom tool's result and a stop request, into a new job's opening list. The create call was refused.

In Claude Managed Agents (beta), a session's `initial_events` array accepts only `user.message` and `user.define_outcome`. The events `user.tool_confirmation`, `user.tool_result` and `user.custom_tool_result` respond to an agent turn, and no agent turn exists yet at creation. The event `user.interrupt` is rejected because there is no turn to stop.

`system.message` is also refused in a session's `initial_events`, which differs from `initial_events` on a scheduled deployment. A list borrowed from a deployment may need that event removed.

Her replay script should keep only the two accepted types in the opening list, since one invalid event rejects the whole request and no session is created.